**A `/corporate-legal:customize` session in order**

This skill, part of the corporate-legal plugin in Anthropic's claude-for-legal repository, instructs Claude to move through the following stages when editing a practice profile.

1. **Read.** Claude opens two files:

```
~/.claude/plugins/config/claude-for-legal/corporate-legal/CLAUDE.md
~/.claude/plugins/config/claude-for-legal/company-profile.md
```

2. **Check for setup.** An absent plugin config, or one with `[PLACEHOLDER]` values left in it, means there is no profile to adjust yet, so the user is told to run `/corporate-legal:cold-start-interview` first.

3. **Map.** The profile is listed by group, each with a one-line summary of its current value: Company / who you are, Active modules, Risk posture, People, M&A module, Board & Secretary module, Public Company module, Entity Management module, Workflow and Integrations. People names the deal team, board secretary, entity management owner and escalation chain. Workflow holds matter workspaces (deal rooms), the closing checklist location and VDR watcher cadence. Integrations reports status and fallbacks for Box, Intralinks, Datasite, CT Corp and Slack.

4. **Ask.** The user picks a section or describes the change in their own words.

5. **Change.** Claude shows the existing value, asks for its replacement, explains downstream consequences, confirms, and writes the config. For a switch in AI bulk-review trust from "check every row" to "spot-check 10%", the skill's sample explanation is that `/ai-tool-handoff` "will QA a 10% sample rather than every extraction."

Throughout, changes are handled singly, and the full interview is not asked again.